# Code review: listing environments on Claude Platform on AWS

A teammate submitted this request as the core of a script meant to collect the full list of environments through the beta List Environments method, `GET /v1/environments`, on Claude Platform on AWS:

```bash
curl https://aws-external-anthropic.$AWS_REGION.api.aws/v1/environments \
    -H 'anthropic-version: 2026-10-21' \
    -H 'anthropic-beta: managed-agents-2026-04-01' \
    --aws-sigv4 "aws:amz:$AWS_REGION:aws-external-anthropic" \
    --user "$AWS_ACCESS_KEY_ID:$AWS_SECRET_ACCESS_KEY"
```

**Comment 1: two headers are absent.** The URL, the `--aws-sigv4` string, the `--user` pair and the version and beta headers all match the AWS form of this call. That form also sends the session token and the workspace ID. Please add:

```bash
    -H "x-amz-security-token: $AWS_SESSION_TOKEN" \
    -H "anthropic-workspace-id: $ANTHROPIC_AWS_WORKSPACE_ID"
```

**Comment 2: one request is treated as the whole list.** This method is paginated, so a single call may return only part of the results. The body has two fields: `data`, the array of `BetaEnvironment` objects, and `next_page`, a string or null. The script should collect `data`, then examine `next_page`. While that field holds a string, send it unchanged as the `page` query parameter of the next request. Stop once it is `null`.

**Comment 3: failures need more than a status code.** The method can answer with HTTP 400 and either `claude_code_key_creator_not_member` or `organization_on_hold`. Both values appear at `error.details.error_code` in the body, so log that path. Keep a fallback branch as well, because the general HTTP errors that any method can return are possible here too.